The Zoom plugin, a partner-built Claude plugin in Anthropic's knowledge-work-plugins repository, addresses video rendering performance for the Zoom Video SDK on the web in its known-limitations reference. Its rule is to use one rendering control for all videos, not one per participant. The reason it gives is that multiple rendering controls severely degrade performance.